**`SKILL.md` placement in an `anthropic_skill` resource**

`SKILL.md` belongs directly inside the skill's top-level folder when you publish with `anthropic_skill` in the Anthropic Terraform provider, as in `my-skill/SKILL.md`. That folder is shared: the `path` of each `file` block begins with it. Its name also has to equal the `name` set in the `SKILL.md` frontmatter, so the example needs `my-skill` as that `name`.

```hcl
file {
  path   = "my-skill/SKILL.md"
  source = "skills/my-skill/SKILL.md"
}

file {
  path   = "my-skill/reference/terms.md"
  source = "skills/my-skill/reference/terms.md"
}
```